SEP-3398, the Model Context Protocol (MCP) process proposal accepted on 2026-10-14, sets a six-month cadence for MCP specification releases. Publication generally falls on the last Tuesday of March and the last Tuesday of September. That weekday rule is the general pattern and not a guarantee: the release managers, who coordinate each cycle, confirm the exact date in the calendar that they publish for that cycle.